**We're a new company about to apply for a business bank account, and the bank handed us a list of documents. Can anything in Orla Finance Ai Recipes check our paperwork first?**

Use orla-recipe-account-opening-pack, one of the skills in the Orla Finance Ai Recipes plugin on the Claude marketplace. It checks a company's document pack, meaning the set of papers a bank asks for, in two situations: opening a business bank account, and a bank's periodic review. The skill takes the bank's own list as its reference and goes through it item by item, so the list your bank gave you is what your pack is compared with. It also checks the issue dates and expiry dates on the documents. Like the plugin's other skills, it can work on a file you attach.